**Q: Say the first draft from /draft-response isn't quite what I wanted. What revisions does that skill in Anthropic's customer-support plugin offer?**

After presenting the draft, Claude is told to offer six kinds of iteration. Three change the message you already have: adjusting the tone (more formal, more casual, more empathetic or more direct), adding or removing specific points, and making it shorter or longer. The other three produce something new: a version for a different stakeholder, the internal escalation note, or a follow-up message for a customer who stays silent. The skill phrases that last offer as "Should I prepare a follow-up message to send after [X days] if no response?"